**Q: My teammates aren't great at writing instructions for Claude, and I don't want to run a training program. If I build an MCP server, who ends up doing the prompt engineering?**

You do, as the author of the server. Model Context Protocol (MCP) servers can expose prompts, which are pre-built instructions that clients use in place of their own wording. You put in the time to craft each one, test it and evaluate it until it behaves consistently across different scenarios. Your teammates then pick the prompt from their client and get the benefit of that work. They never need to become prompt engineering experts, because the expertise is already built into what the server hands them.